# Decision guide: getting Agent Skills into a cloud-hosted or sandboxed agent

A locally running agent discovers Agent Skills by scanning the user's filesystem for directories that contain a `SKILL.md` file. An agent in a container or on a remote server has no access to that filesystem, so its discovery mechanism depends on the scope each skill belongs to.

| Scope of the skill | How it reaches the agent |
| - | - |
| Project-level | Travels with the cloned repository and is scanned from the repo's directory tree |
| User-level or organization-level | Provisioned from an external source |
| Built-in | Packaged as static assets in the deployment artifact |

**The skill is specific to one repository.** This is often the easiest case. As long as the agent works on a clone of the repository, the skills come along with the code, even inside a sandbox.

**The skill belongs to a user or an organization.** Nothing at these scopes exists in the sandbox, so you have to bring it in. Example mechanisms include:

- cloning a configuration repository
- accepting skill URLs or packages through the agent's settings
- letting users upload skill directories through a web UI

**The skill ships with the agent itself.** Bundle it into the agent's deployment artifact as a static asset. It is then present in every session, and no external fetch is required.

Only discovery differs between hosted and local agents. After the skills are available to the agent, parsing `SKILL.md`, disclosing the skills to the model and activating them proceed just as they do for an agent on the user's own machine.